Every Sunday night, a sales operations analyst assembled the weekly pipeline summary by hand so that it would be waiting in Slack on Monday. He set a phone alarm to remember it, and the summary went missing whenever he traveled.

Work that repeats on a schedule can be handed to Claude Tag, which is Claude working in a team's Slack channels with its own accounts in the team's tools. Given standing work, Claude Tag runs it on its own. A Monday-morning routine, for example, posts its report before anyone opens Slack. The analyst doesn't create the routine on a settings page: he shapes it by talking to Claude Tag in the channel. Claude Tag is available on Team and Enterprise plans.